The dcf-model skill in Anthropic's financial-services repository summarizes its top 5 errors in building a discounted cash flow (DCF) model, each with a remedy:

1. Formula row references off: define all row positions before writing formulas.
2. Missing cell comments: add comments as cells are created, not at the end.
3. Simplified sensitivity tables: populate all cells with full DCF recalculation formulas, not approximations.
4. Scenario block references wrong: ensure IF formulas pull from the correct Bear/Base/Bull blocks.
5. No borders: add professional section borders for a client-ready appearance.